Every week, more employees at Priyanka's company want to automate their own tasks. As head of IT, she is glad of the interest, but she needs to decide what these automations may touch and what they may cost before she approves a tool.

According to its Claude Marketplace listing, the AI agent platform Gumloop gives these decisions to IT. The listing names four things that IT controls: which models agents use, what data they can access, what actions they can take, and how much they can spend. Under the heading "Stay in control", it also lists what can be governed across the company: access, approved tools, models, data movement and spend. Priyanka can compare that list with her own questions. Her concern about cost falls under spend, and her concern about what agents touch falls under data access, permitted actions and approved tools.